**Creating a prompt evaluation dataset: two options**

A prompt evaluation dataset, the set of inputs fed into a prompt to test it, can be produced in either of two ways. A developer can write the entries by hand, or can have Claude generate them automatically. Claude Academy's "Building with the Claude API" course names both options and then demonstrates the automatic one, with a Python function that asks Claude through the Claude API for a list of AWS-related coding tasks.